A git branch switch during a Claude Code session changes which files Claude sees but not the conversation. Claude always sees the files of the current branch, so after the switch it sees the new branch's versions. The conversation history stays the same, carrying everything discussed before the branch changed into the rest of the session.